**Connecting a single session and confirming its status**

When you want one particular local or SSH session from the Claude Desktop Code tab to be visible on your other devices, connect that session directly. Its current state is visible in the session details panel, where the **Environment** card holds a switch showing whether it is connected. Two actions make the connection: flipping that switch, labeled **Remote Control**, or entering this command in the session's prompt box:

```
/remote-control
```